**I tried guessing `anthropic_agent` and `anthropic_vault` as Terraform resource names. What are the real ones?**

Most Managed Agents types in the `anthropics/anthropic` provider carry `beta` in the name:

- Agents and environments: `anthropic_beta_agent`, `anthropic_beta_environment`
- Vaults: `anthropic_beta_vault`, `anthropic_beta_vault_credential`
- Memory: `anthropic_beta_memory_store`, `anthropic_beta_memory`
- Deployments: `anthropic_beta_deployment`
- Skills: `anthropic_skill`

Watch the last one, since `anthropic_skill` has no `beta` segment. This list isn't exhaustive: the Terraform Registry shows further resource types, along with the data sources. The provider itself is in beta, so expect breaking changes. Claude Managed Agents on Amazon Bedrock uses separate types, such as `anthropic_beta_bedrock_agent`, and fewer resources are available on Claude Platform on AWS and on Claude Models on Google Cloud (Anthropic managed).